Sixty to 90 minutes is how long Anthropic's README for the Claude for Manufacturing plugin says a supervisor spends hand-building the morning report. The plugin produces it instead: planned versus actual output, the three components of overall equipment effectiveness broken out, stoppages ranked by duration and by count, dollar figures for scrap and downtime, week-on-week movement, and today's exceptions. Each exception arrives with a single proposed schedule move and an account of what it pushes aside. Asking "how did we do yesterday?" or "what's our OEE?" starts the skill, `daily-production-report`.